**Browser shims in anthropic-sdk-typescript**

A hand-written browser shim in anthropics/anthropic-sdk-typescript makes every one of its value exports throw this message, with the export's name filled in:

```
<exportName> requires Node.js or a Node-compatible runtime
```

A new Node-only subpath in the SDK needs an entry in the `browser` field and another in the hardcoded list in `scripts/utils/postprocess-files.cjs`. It also needs runtime and type-level parity tests, like `tests/tools/node-browser-stub.test.ts`.